`MemoryTool20250818.builder().build()` produces the memory tool for a Claude API request in the Anthropic Java SDK. No setter appears between `builder()` and `build()`. The resulting object goes to `.addTool(...)` on a request for the non-beta endpoint, `client.messages()`, and the class is imported from `com.anthropic.models.messages`.

```java
import com.anthropic.models.messages.MemoryTool20250818;

// on the request builder:
.addTool(MemoryTool20250818.builder().build())
```